The prospect-intake skill in Claude for Financial Advisors, a Claude Cowork plugin for financial professionals, starts the intake of a new prospect. It works with or without the prospect's files in hand. A request that names a new prospect and attaches no documents counts as a normal starting point, because the first step of the skill searches the tools that the advisor has connected.